**`availableModels` fallback to the lead's model**

When the `availableModels` allowlist blocks the model chosen for a Claude Code agent team teammate, and Claude Code can't substitute a permitted version of the same family, the teammate runs on the lead's model. This covers a value that isn't a family alias, an alias such as `opus` on a provider where substitution doesn't operate, and an alias whose family has no permitted version. If `CLAUDE_CODE_SUBAGENT_MODEL` is set, Claude Code tries that model first, under the same rules. Agent teams are experimental.